**I fetched a Claude Tag Bundle and expected to see everything it gives access to. All I got was some descriptive fields. Did I do something wrong?**

Nothing went wrong. In the Claude Tag API (beta, Claude Enterprise organizations only), the Bundle object carries the Bundle's name, its description, and its instructions. The access that the Bundle grants is not part of that object. Its type is `beta_claude_tag_bundle`, found on `beta/organization/claude_tag/bundles`. If your script audits what a Bundle can reach, the Bundle object alone cannot answer that question. Repository access, for example, is read with a separate request, Get Bundle Repositories, which returns the write access list and the read-only list.